**Q: Our forum is looser than our news comments. Can the Claude Cookbook content policy enforcement pipeline treat similar content differently depending on where it appears, or do I need two pipelines?**

One pipeline handles it. In the Python notebook "Content policy enforcement with Claude", compiled rules can have a scope, a condition on context such as state or channel that decides whether the rule applies. The synthetic evaluation samples show the effect. Profanity in news comments fired `1.2a_profanity_news_comments` and was blocked, while profanity in the forum fired `1.2b_profanity_forum` and was only flagged. Likewise, a compliant wine ad was approved, but a wine ad in the email channel fired `5.2_no_alcohol_gambling_email` and was blocked. These rules are invented examples, not real moderation requirements.